One script can stand in for a whole run of `tool_use` and `tool_result` exchanges on Claude Platform. Claude is the author of the script, which invokes each needed tool function, and Anthropic's code execution sandbox is where it executes. A sequence of tool calls that used to need one roundtrip per call collapses into that single code block. Claude Platform calls this capability programmatic tool calling.